**My `search_result` blocks get rejected, yet I have no cited text at the top level of the user message**

Retrieval app on Claude API version `2026-10-21`. 400 on every request that includes results.

**Answer:** Look inside the `search_result` blocks. The ban on `citations` in `user` messages reaches the `text` blocks nested there: any `text` block in a `user` message with a non-empty `citations` array returns a 400 error. Remove `citations` from those text blocks.

Don't remove this setting, which is still valid on search results and documents:

```json
"citations": {"enabled": true}
```

Citations on `text` blocks in `assistant` messages, such as Claude's earlier replies that you send back, are also still accepted.